A document submitted as an NDA may carry substantive commercial terms, exclusivity, or other obligations that go beyond confidentiality. In that case it is treated as not actually being a non-disclosure agreement, and this single finding places it in the most serious screening class, RED (significant issues). The rule appears among the RED triggers of the triage-nda skill, which is part of the legal plugin in Anthropic's knowledge-work-plugins repository on GitHub.